**Keeping Windows profiles on virtual desktops**

Keeping each user's Windows profile is an additional step for some virtual desktop deployments of Claude Desktop for Claude for Government. It applies to Windows virtual desktops that reset when users sign out. On those desktops, administrators do it as well as running the Cowork readiness check on one desktop in each pool, which verifies most virtualization requirements for Cowork, the agentic workspace in Claude Desktop.